**Does Claude put my MCP App on a solid background that I need to override somehow?**

No. Claude renders an MCP App inside a sandboxed iframe, and every frame between your widget and the chat surface already has a transparent background. There is nothing on Claude's side for you to switch off. The conversation shows through for as long as your own document doesn't paint over it.

If your widget still appears as an opaque box, look at your own document and UI resource. Leave the `<html>` and `<body>` backgrounds unpainted, declare `color-scheme` in the document head so the browser doesn't add its own opaque backdrop, and request a borderless frame with `prefersBorder: false` in the UI resource's `_meta.ui`.